Every week Solveig, a release manager, copies small requests out of pull request comments and hands them to whoever is free. She also compiles a morning summary of commits by hand. Her team already receives automated review comments from Claude, but comments don't do either chore.

Those comments come from Code Review, the managed service that handles review only. Work beyond review belongs to the Claude Code GitHub Action, `anthropics/claude-code-action@v1`. It is meant for custom CI: implementing changes from a comment, running scheduled reports, or anything else that would normally get a workflow. The action runs the agent on PR comments, scheduled jobs and any GitHub event.

Solveig's team would write one workflow for `@claude` mentions and one on a cron schedule. While the action runs, she can watch it work through its steps in the Actions tab, like any other GitHub workflow.